**When editing a Claude Tag Bundle credential requires the secret**

Two kinds of edit to a Claude Tag Bundle credential require the secret in the request: one that makes the credential match requests it previously did not match, and one that alters a setting in `auth`. The edit is all or nothing, so a single refused field means nothing is stored. Omitted fields keep their values, and the identifier stays the same. Credentials with `read_only` set to true are edited in claude.ai instead. The endpoint is Update Bundle Credential in Anthropic's beta Organization API:

```
POST /v1/organizations/claude_tag/bundles/{bundle_id}/credentials/{credential_id}
```